The Benchling connector is a listing in the Claude marketplace, found at claude.com/marketplace/plugins/benchling. It gives access to Benchling's scientific AI for research directly inside Claude. The listing's one-line summary reads "Access Benchling's scientific AI for research in Claude," and the page carries an "Add to Claude" link for adding the connector.